An educational publisher is building an essay-feedback service that has to run through a school term ending in June 2027. The engineering lead does not want to swap the underlying model partway through and asks how long Claude Fable 5.2 will stay available.

Three lifecycle facts answer the question. Claude Fable 5.2 (`claude-fable-5-2`) was released on November 9, 2026. Its status is Active (latest). Its retirement will come no sooner than November 9, 2027, one year after release.

The June 2027 end date falls before that earliest retirement date, so the term is covered. The wording "not sooner than" gives a lower bound and does not schedule a shutdown for that day. If the publisher extends the service into a period running past November 9, 2027, the team should check the model's status again when planning it.